**When the stitch pattern comes out broken**

An embroidery shop's agent converts logos into stitch files. If a conversion dies midway, the worker returns a preview picture of the ruined pattern, and sometimes it returns nothing. Farid passes along whatever he gets as the error report.

Neither output works as an error on the Claude API. A `tool_result` with `status: "failed"` says that the call ended with an error, and its `content` must be text and can't be empty. The same rule covers `is_error: true`, so switching flags doesn't avoid it. Farid should describe the problem in words and keep a fallback sentence for the silent cases:

```json
{
  "type": "tool_result",
  "tool_use_id": "toolu_01",
  "content": "Conversion stopped: the logo has more colors than the machine has threads.",
  "status": "failed"
}
```

He leaves `is_error` off this block, because a block can't have both fields.